"Review the auth module." can be waiting for the agent from the moment its session exists. In the Claude Managed Agents beta, that text is wrapped as an event, `{"type": "user.message", "content": [{"type": "text", "text": "Review the auth module."}]}`, and sent at creation. The request may also give the session an optional `title`, attach key-value pairs under `metadata`, and include `"async_tools": {"type": "enabled"}`. System messages and tool results are not accepted among these opening events, and validation is all-or-nothing. The CreateSession field that holds them, up to 50 in total, is `initial_events`.